# Troubleshooting guide: `anthropic_beta_claude_tag_slack_workspace`

These entries cover the resource in the public-beta Anthropic Terraform provider that manages a Slack workspace's Claude Tag settings. Terraform clears any setting omitted from the `settings` argument, and the workspace inherits it.

**Claude switched on or off after an apply.** Check whether `settings` includes `enabled`. Clearing it can turn Claude on where it was off, or off where it was on, so the provider's documentation says to state the wanted value.

**Claude came on before Claude Tag was launched.** Until launch, a workspace connected in claude.ai stores `enabled = false`. If that is cleared, Claude can be on before the setup has saved a monthly spend limit for Claude Tag. Look at the limit in claude.ai, in Settings under Usage.

**It is unclear where a value comes from.** Read `sources`, which gives the settings level behind each value in `settings`. It is one of four read-only attributes, with `slack` (Slack's own identifier for the workspace), `created_at` (when the workspace was set up, by whichever route, unchanged for as long as `id` is) and `updated_at`.

**`updated_at` moved, yet no setting differs.** The attribute tracks Claude Tag's record of the workspace. Every setting change moves it, but so can a change to something that no response holds. A later time means only that the workspace should be read again. Attaching or detaching a Bundle does not move it by itself.

**The API stopped accepting a beta value.** The optional `betas` list of strings adds `anthropic-beta` header values to the provider's `betas` and to `experimental-claude-tag-2026-10-21`, which is always sent. Correct the list and run `terraform apply -refresh=false`. Changing only this list is an in-place update.